**Claude answers one person in Slack and not another**

Two colleagues share a Slack channel, and only one gets answers from Claude Tag. The one being ignored or refused should send an `@Claude` mention and note the response word for word. Complete silence, without even a reaction, is unusual here; the Claude admin (the manager of the organization's account at claude.ai) should be told which channel and which person are affected. If the response talks about access or permissions, the organization has limited who can use Claude, and the relevant control is the member access setting.